The Claude Enterprise Analytics API, available to Claude Enterprise organizations, places its endpoints under `https://api.anthropic.com/v1/organizations/analytics/`. A cURL request to one of them passes the Analytics API key, which the primary owner creates in claude.ai, in the `x-api-key` header. The request also includes the `anthropic-version` header.